Context editing on Claude Platform removes old `tool_result` blocks, the outputs returned by tools, from the conversation history after they have done their job. The conversation carries on without a restart. The feature fits long conversations in which early results have stopped being relevant, such as an agent loop that produces hundreds of intermediate results.